**Q: My internal MCP server requires its own authentication. My understanding is that going through an Anthropic MCP tunnel doesn't replace that. Is that so?**

Your understanding is right. An Anthropic MCP tunnel carries encrypted traffic between Claude and your private network, but it does not authenticate to the upstream MCP server, the one the proxy forwards requests to. The `/create-docker-mcp-tunnel` command in the mcp-tunnels plugin states this in its step on calling the server from Claude.

If the upstream requires its own auth, you supply it the same way you would for any other MCP server. The tunnel token in `.env` has a different job: it authenticates the outbound tunnel connection.